Whether a newly designed protein provokes an immune response is decided by in vitro experiments, namely donor T-cell assays and MAPPs, rather than by computation. What can be worked on computationally is limited to two levers, aggregation risk and epitope density. The label "human-like" is ruled out for any de novo sequence. That position, and the instruction that Claude never use the label, are set out in the immunogenicity guidance of the Binder Gauntlet skill from anthropics/life-sciences.